The night before presenting to the leadership team, a product manager wants someone to find the holes in his deck. His colleagues have gone home, and he knows he is too close to the material to see what is missing.

Employees at IG Group, which uses Claude for Work, handle this by treating Claude as a strategic advisor. Anthropic's case study quotes one of their prompts:

```
If you were my coach, how would you critique this?
```

The purpose is to identify blind spots. The case study says the practice has proven invaluable for preparing executive communications and for crafting messages that resonate with specific stakeholders. The product manager can give Claude his material along with that same question, as IG Group's staff do.